A doctoral candidate has worked out, in great detail, a mechanism in an organism few people study. He worries the thesis is minor because the finding may not carry over to other species.

The Basic Science framework in the Optimization Function Selection skill, part of Anthropic's bio-research plugin, gives him a way to judge. It has two axes: how much was learned, and how general or fundamental the object of study is. The skill holds that a high score on either axis yields substantial impact and states, "You don't need both." Limited generality can therefore be offset by a high score on learning.

To place the work, the skill offers four key questions. How many systems or organisms does this apply to? Does it update understanding of a fundamental process? Will textbooks need to be rewritten? What new questions does this open?